Working through the attachments of a Claude project, an administrator at a publishing house, Hana, sees entries of the kind `project_file`. She has their ids but has spent a while looking for a project-specific way to download them.

The chat file download in the Claude Compliance API handles these too. `GET /v1/compliance/apps/chats/files/{claude_file_id}/content` downloads files referenced in chat messages, and it is also the endpoint to use for the id of any `project_file` that a project's attachments endpoint returns. Although the path mentions chats, Hana passes the `project_file` id as the `claude_file_id` path parameter. With that id stored in `CLAUDE_FILE_ID`, she runs:

```bash
curl https://api.anthropic.com/v1/compliance/apps/chats/files/$CLAUDE_FILE_ID/content \
    -H 'anthropic-version: 2026-10-21' \
    -H "Authorization: Bearer $ANTHROPIC_COMPLIANCE_API_KEY"
```

The response is the project file's binary content.